**Claude Models on Google Cloud (Anthropic managed) in SSH remote sessions**

Claude Models on Google Cloud (Anthropic managed) works in SSH remote sessions of Claude Desktop on third-party (3P) with a credential helper, or with in-app Google sign-in when **Google OAuth scopes** is empty or no wider than the default. In-app Google sign-in with wider scopes, a credentials file and gcloud sign-in each need a Linux or macOS host with a sign-in on the host, and are refused on Windows hosts. The credentials file has to be below the user's home directory on the device. Before Claude Desktop 20.12914.0, in-app Google sign-in is refused and the Google sign-ins on the host don't work.